**Five assumptions that fail in project cost reports**

Each assumption below sounds reasonable but doesn't hold for Usage and Cost Analytics API reports by project and project tag, a beta feature that uses the header `analytics-usage-cost-2026-08-24`.

**"A tagged chat always lands under a tag value."** In a report grouped by project and project tag, usage outside a project goes to a row with no project ID and no tag value, even when its chat or session has a tag. Usage from products that don't record a project goes there too.

**"A Research run is charged wholly to its project."** Part of the cost of each claude.ai Research run appears without a project ID. The chat's own messages do count under the chat's project.

**"Local work for a project always shows that project."** Some usage from Claude Code or Cowork on a person's own computer has no project ID when that person can't open the project. It may have been deleted, may sit outside your organization, or may be a private project that someone else owns.

**"A parent organization's key can do whatever a child's key can."** Grouping or filtering by project tag with a parent organization's key returns `400`. Use the Analytics API key of each child organization.

**"Matching timestamps prove that nothing changed."** The `data_refreshed_at` timestamp on every page of a report is a copy of the first page's value, and results can change between pages. If a report and its total (the same request without group-by values) share a timestamp and still disagree by more than rounding, verify that you read all the pages. If you did, send both requests again.